**Two eval wirings for a skill file**

Eval wiring, for a skill or instruction file tuned in `/claude-api hillclimb`, is the route by which the file reaches Claude during a run. Appending the file into the system prompt isolates one question: "is the content good?" Loading it through the app's real skill-discovery path adds a second: "does the model find and use it?" Neither route is wrong, but they measure different things. The user chooses the question, and the eval runner must be set up to deliver the file accordingly.